A high school teacher wants a reusable package that helps Claude build lab worksheets. She is impatient to see files appear and wonders whether the early questions and planning can simply be jumped over.

The skill-creator skill, a guide for creating effective skills that is kept in the plugin-dev plugin (anthropics/claude-plugins-official), sets a rule for this. It tells Claude to follow its "Skill Creation Process" in order when creating a skill, skipping steps only if there is a clear reason why they are not applicable.

The first step shows how that exception works. Step 1, "Understanding the Skill with Concrete Examples", is to be skipped only when the skill's usage patterns are already clearly understood. If the teacher has not yet settled how the worksheet skill will be used, that step comes before Step 2, "Planning the Reusable Skill Contents".